**Design note: why our Claude feature includes an evaluation pipeline**

**Context.** We are building a feature on Claude that has to be reliable. That takes two practices working together. Prompt engineering gives us techniques for writing better prompts, and prompt evaluation measures how well the resulting prompts work. Our plan already covered the first. This note records the decision about the second.

**Options considered.** Once a prompt is drafted, there are typically three paths:

1. Test it once and accept it.
2. Test it a few times and tweak it to handle a corner case or two.
3. Score it in an evaluation pipeline and iterate on the objective data.

**Decision.** We chose the third path. An evaluation pipeline is automated testing that yields measurable scores for how well a prompt handles a variety of inputs. The first two paths would leave us relying on gut feelings and limited manual testing, while the pipeline gives us objective data about performance.

**Cost accepted.** Scoring and iterating this way takes more work and more cost upfront than trying the prompt by hand. In exchange we get much more confidence in the prompt's reliability, which is the property this feature needs.

**Consequences for the workflow.** Drafting and revising prompts remains prompt engineering work. Each draft then goes through the pipeline, and the next revision is based on its scores instead of on an impression that the output looks fine.